**Our cloud strategy is split between AWS and Google. Where can Claude Managed Agents run, and does security work identically?**

Claude Managed Agents is in beta, under the beta header `managed-agents-2026-04-01`, on four platforms: the Claude API, Claude Platform on AWS, Amazon Bedrock, and Claude Models on Google Cloud (Anthropic managed).

Security is not identical everywhere. On Amazon Bedrock, some of the settings Anthropic recommends are unavailable and others have different defaults, so check what differs there first. AWS describes what you secure on Bedrock in [Security and IAM roles for Claude Managed Agents](https://docs.aws.amazon.com/bedrock/latest/userguide/claude-managed-agents-bedrock-security.html). On Google Cloud, read about access through Google Cloud IAM before relying on workspaces to limit access.